Java applications that reach the Claude API through a token-checking gateway cannot set both `apiKey` and `authToken` on a builder in Anthropic Java SDK v3, because `build()` rejects two credentials. The token goes in `Authorization` and the key in `X-Api-Key`, both written as plain headers. The gateway has to remove its `Authorization` header before forwarding, as each request to the Claude API should carry one credential. The builder method for both headers is `putHeader`:

```java
AnthropicClient client = AnthropicOkHttpClient.builder()
    .putHeader("Authorization", "Bearer " + gatewayToken)
    .putHeader("X-Api-Key", apiKey)
    .build();
```